Greater efficiency, accuracy and confidence across financial operations is the goal that one finance platform sets out in its Claude Marketplace listing. To get there, the listing says, the platform pairs advanced AI capabilities with deep expertise in financial processes and with controls that are built in. Verity AI and Claude are named as what powers this product, which is BlackLine.